Some terms reach beyond confidentiality and are worth catching before a non-disclosure agreement is signed: employee non-solicitation, a non-compete, a restriction on either party holding similar discussions with others (exclusivity), a standstill outside an M&A (mergers and acquisitions) context, and any assignment or license of intellectual property. Audit rights belong with them, being unusual in standard NDAs. Flagging these terms is a job assigned to Claude under the "Problematic Provisions to Flag" criterion of the triage-nda skill, which belongs to the legal plugin in Anthropic's knowledge-work-plugins repository.